The document intake prompt in the `onboarding` skill of Claude for Manufacturing is the message that invites a plant to hand over its files during setup. It opens: "Drop in whatever you have from this list — any count, any format. I'll read through them and only ask what they don't answer." The prompt then names exact documents under four headings: Production and maintenance data, Quality, Quoting and commercial, and Plant setup.